**Scoring a prompt against many sample inputs**

To see how a prompt performs across many inputs on the Claude API, run every input through the same sequence. Fill the template's placeholder with one sample input, have Claude respond to the filled-in prompt, and let a grading component score the response. Three question and answer pairs might come back scored 10, 4 and 9. The sample inputs are called test cases, the collection of them is the dataset, and the scoring component is the grader. Claude Academy's course "Building with the Claude API" calls this whole workflow the evaluation pipeline.